Out at a work site, an equipment operator needs to check a maintenance step before restarting a machine. The answer exists somewhere in the company, but not in front of him.

Charm Industrial, a carbon removal company, handles this by putting Claude inside Slack. According to Anthropic's case study, the integration gives Charm's field operators instant access to operational knowledge. Workers can ask about three kinds of information: safety protocols, maintenance procedures and technical specifications. They do so directly where they work. An operator at Charm in this position would put the maintenance question to Claude in Slack. The case study calls this field operations support and lists it among Charm's key implementations of Claude.